**Before I click through the EFS terms: what changes right then, even if I haven't touched a workspace yet?**

Accepting the terms for Enterprise Frontier Safeguards (EFS, in beta) reaches past the workspaces you intend to use on Claude Platform on AWS. The Compliance API turns on and begins recording activity. That happens for your organization and also for any other eligible organization linked to your Verification Portal profile (portal.anthropic.com), so check which organizations are linked. You can't switch the Compliance API off yourself in a Claude Console organization that has EFS.

Acceptance also lets an Organization Admin turn off Anthropic Human Review. What getting access doesn't do is turn EFS on for any workspace; that remains a separate step.